Two proposals sit on Dmitri's desk at a software company. One AI agent would only look up rows in a single product database. The other would hold administrator rights over the firm's cloud environment. He needs a way to tell his board how different the two risks are.

The term he needs is "blast radius", one of the agentic security concepts in Anthropic's guide "Zero Trust for AI Agents". Blast radius measures the potential damage if something goes wrong. The guide marks out both ends with examples that match his proposals: an agent with read-only access to a single database has a small blast radius, while an agent with administrative access to cloud infrastructure has an enormous one. Dmitri can report the first proposal at the small end and the second at the enormous end.